# How to write the callback handler for connector sign-up

In connector sign-up with Claude (beta; parameters can change), the callback is the moment when a person returns from Claude's approval page to your authorization server. Before sending them away, your server should have generated a random value, saved Claude's validated request and the time under it in the browser session, stored the `nonce` and code verifier under it, and sent it as `state`.

1. **Recover the context.** Use the returned `state` to find Claude's saved request, along with your `nonce` and code verifier.
2. **Check the issuer.** Confirm the callback's `iss`. If it is missing or wrong, or if `state` matches neither a saved request nor a flow that your product started, redirect to an error page on your own site.
3. **Establish identity.** Exchange the code and validate the ID token.
4. **Search in order.** Look up the account by `sub` first, then by email address. An email match can mean that the person must log in to that account before you go on.
5. **Preserve the request.** A server that resets the session at login must carry Claude's request into the new session. Keep the random value in every page you render so that two tabs stay separate.
6. **Keep onboarding short.** A new account's sign-up steps run in the same browser session. Claude's request lasts 30 minutes, and you may redirect to its `redirect_uri` only within that time.
7. **Go to the permission screen.** Do this even when the request had `idp_hint=claude`. Anyone can add that parameter, so the person needs to see which OAuth client wants access.